`created_at`, `updated_at` and `archived_at` are the three read-only timestamp strings on each item from the `anthropic_beta_bedrock_agents` data source in the Anthropic Terraform provider (public beta). `created_at` records when version 1 of the agent was created and is the same on every version. `updated_at` records when the version shown was written. `archived_at` records when the agent was archived and is null if it is not archived.

```hcl
data "anthropic_beta_bedrock_agents" "all" {}

output "last_written" {
  value = data.anthropic_beta_bedrock_agents.all.items[*].updated_at
}
```